Claude Console lets a developer craft a prompt and test it against Claude directly in the browser. Its address is https://platform.claude.com/, and it is one of the resources Anthropic offers for getting started with Claude Platform. A developer writing instructions for a ticket-routing feature could open Claude Console, draft the wording there, test it, and revise the prompt based on what Claude returns.